Anticipating the buyer's findings and managing the outward flow of information, rather than reviewing inbound documents, is how the corporate-legal plugin in Anthropic's claude-for-legal repository describes sell-side M&A. That view changes the behavior of the plugin's diligence-issue-extraction skill once sell-side context is set. To capture that context, attorneys who do any sell-side work get three extra questions: who chooses data room contents, whether a disclosure memo or issues log is prepared, and which business-side people they coordinate with to fill the data room. These appear in the sell-side specifics step of the cold-start-interview skill.